**My agents' build scripts download dependencies from several sites. I figured the egress proxy in self-hosted Claude Managed Agents only touches requests that carry a credential, so those downloads are unaffected, right?**

They're affected. Turning on `cma-egress`, the egress gateway, puts two limits on your sandboxes. First, the gateway becomes their only route to the internet. Second, it connects to nothing except the hosts named in the server's `egress.allowed_hostnames` setting.

Every host that your agents' commands download from therefore belongs on that list, whether or not a credential is involved. Each entry has to be an exact public hostname such as `api.github.com`, because wildcards aren't allowed.